**`claude doctor` and the `nul` file on Windows**

`claude doctor` gained a Windows-specific warning in Claude Code 2.1.359, released on January 5, 2027. The warning explains a stray file named `nul`. According to the release, such a file is left behind by a hook or by a status line. The addition was listed for Windows.

```
claude doctor
```